**`claude mcp serve` progress updates**

`claude mcp serve` was improved in Claude Code 2.1.271, released September 14, 2026, so that a running tool call sent a progress update every 30 seconds.

```
claude mcp serve
```

The updates served two ends. Clients could show that the call was still running, and idle timeouts no longer aborted a long command that printed nothing.